The target selection committee meets soon, and Noor, a translational scientist, has to brief it on risks for an anti-inflammatory programme. She needs the known adverse events and safety issues tied to acting on a candidate protein, including evidence from clinical trials, post-marketing surveillance and genetic studies, to inform the risk-benefit discussion.

Target prioritization using safety data is one of the uses of Claude's Open Targets connector, which gives access to the Open Targets Platform. Noor can start with:

```
Are there known safety events associated with targeting PTGS2?
```

In response, the Platform provides comprehensive safety information from multiple sources. She can explore that information in more detail with follow-up questions, and she can compare it across different targets, which lets her set PTGS2 beside the committee's other candidates.